**The `reason` from `$.theme.clear()`**

`$.theme.clear()` (Claude Code v2.1.319 or later) removes the session's theme, including any mod's backdrop, and resolves with a `reason` that a command can send back as text. In this JavaScript hook for a `/plain` command, a mod named `night-sky` makes the transcript show `night-sky: the theme is cleared`, with the mod's name first. Call it only at the user's request.

```javascript
on('command.run', { command: 'plain' }, async ($) => {
  const cleared = await $.theme.clear()
  return { text: cleared.reason }
})
```